The `oss-review` skill in the ip-legal plugin of Anthropic's claude-for-legal repository divides copyleft licenses into two buckets. Weak copyleft covers LGPL-2.1, LGPL-3.0, MPL-2.0, EPL-1.0, EPL-2.0 and CDDL, which call for file-level or library-level source disclosure, with linking rules that vary. Strong copyleft covers GPL-2.0, GPL-3.0, AGPL-3.0, OSL and EUPL (depending on version), which call for broad source disclosure. AGPL extends that obligation to network use.